**Migration note: effort control when moving from the Messages API to Managed Agents**

A research assistant currently calls the Messages API on the Claude API with the Python SDK, and it lowers effort for simple follow-ups:

```python
client = anthropic.Anthropic()

response = client.beta.messages.create(
    model="claude-sonnet-5-6",
    max_tokens=4096,
    output_config={"effort": "high"},
    messages=[
        {"role": "user", "content": "Compare three ways to index a large table."},
        {"role": "assistant", "content": "B-tree, hash and partial indexes each suit different queries."},
        {"role": "system", "content": [], "output_config": {"effort": "low"}},
        {"role": "user", "content": "List just the three names."},
    ],
    betas=["mid-conversation-output-config-2026-07-01"],
)
```

The empty `system` message is a per-message effort change. It sets a new level for later turns while the top-level value stays at `high`. The `betas` argument supplies the required beta header. Beta headers are how Claude Platform opens experimental features and new model capabilities before they join the standard API.

**What does not carry over.** Managed Agents does not offer per-message effort. The replacement works at session level: set effort for a session by overriding the agent's model settings.

**What stays on the Messages API.** Any flow that must switch effort between turns with a `system` message remains a Messages API call. On the Claude API, the beta covers ten models:

- Claude Fable 5.2 and Claude Fable 5.1
- Claude Mythos 5.2 and Claude Mythos 5.1
- Claude Opus 5.6, Claude Opus 5.5 and Claude Opus 5
- Claude Sonnet 5.6 and Claude Sonnet 5.5
- Claude Haiku 5.5

The model in the code, `claude-sonnet-5-6`, is among them. Claude Fable 5 is not, and it returns a 400 error: `output_config.effort requires a model that supports per-turn effort; this model does not`.